Moving a Claude Code cloud session from Anthropic's infrastructure to hosts inside your own network does not change how it counts against your organization's Claude Code usage. Usage is consumed in the same way in both places. This is the billing rule for self-hosted environments, the public beta through which Team and Enterprise organizations run cloud sessions on their own compute.